Reviewing a skill or plugin that Claude has drafted as several Markdown files does not require a separate message for each fix. You can go through the files and mark changes in more than one of them, checking the file list for a count of what is pending per file. Those edit requests collect in your next message, and sending that single message has Claude carry out the full batch in one pass.